A reader of a regulatory digest needs to know what changed, why it might matter to the practice at hand, where to read the original, and any effective date or comment deadline that applies. Only items above the FYI tier get those details, as a one-line summary, a relevance hook, a link and a date. Items at FYI level receive a count without individual summaries. This is the Enrich step, Step 3, of reg-feed-watcher in the regulatory-legal plugin of Anthropic's claude-for-legal GitHub repository.